A district IT security officer is filling in a vendor questionnaire before approving Claude for Teachers, and the form asks about encryption, staff access, audits, and outside vendors. These are the answers.

Stored data is encrypted with AES-256, and data in transit is protected by TLS 1.2 or better. Every system that holds the data requires multi-factor authentication, and only staff who need access have it. Third-party audits and penetration testing take place annually. Certifications, SOC 2 among them, are available at Anthropic's Trust Center.

On outside vendors, Anthropic gives notice in advance of adding a new subprocessor, and there is a 15-day window to object. The officer can also note that districts may audit Anthropic's controls once per year.